**"Supported with limits" in async tools**

Server tools, the MCP connector, programmatic tool calling, message threads and server-side fallback all carry the same support level with async tools in the Claude Messages API: supported with limits. For the first three, the stated limit is that their calls can't be async. They may appear in a request that uses async tools, subject to rules on what to send beside them. Message threads and server-side fallback each have limits of their own.